**Q: Where do I put the environment key for my `self_hosted` worker? Running Managed Agents through Claude Platform on AWS.**

You don't use one there. On Claude Platform on AWS, the worker for a `self_hosted` Claude Managed Agents environment authenticates with IAM in place of an environment key. The worker is your own process that executes the agent's tools instead of a container provisioned by Anthropic.

A second difference affects design: those `self_hosted` sessions on Claude Platform on AWS can't attach memory stores. If your agent was planned around a memory store, account for that limit before committing to this setup.